**The proxy rule for Claude is in place. How do I check that it works?**

Send a request from the restricted network using your organization's API key. Tenant Restrictions (network-level access control for Claude Enterprise plans and Console organizations) rely on your proxy injecting the `anthropic-allowed-org-ids` header, so the test has to run from the network where that happens. This curl command does it:

```
curl https://api.anthropic.com/v1/messages \
-H "x-api-key: $CLAUDE_API_KEY" \
-H "anthropic-version: 2023-06-01" \
-H "content-type: application/json" \
-d '{"model":"claude-sonnet-4-6","max_tokens":1024,"messages":[{"role":"user","content":"Hello"}]}'
```

The command doesn't set the allowlist header itself, since the proxy adds it. A 403 with error code `tenant_restriction_violation` means the organization isn't on the allowlist, and a 400 about `anthropic-allowed-org-ids` headers means the proxy is sending them incorrectly.